**Upgrade notes for host developers: versions 0.3.280 to 0.3.282**

These notes cover the Claude Agent SDK for TypeScript and sort four changes by the work they require.

**May need a code change.** In 0.3.281 the `Settings` type's `attribution` field became `boolean | {...}`. TypeScript that reads `attribution.commit` from returned settings has to narrow the type first, for example by ruling out the boolean case:

```ts
const { attribution } = settings;
const commit = typeof attribution === 'object' ? attribution.commit : undefined;
```

**May need an environment change.** Version 0.3.280 added an optional `fireReason` to the `SDKMessageOrigin` of task notifications. A local host that declares a scheduled-task fire has that declaration honored only when it started the process with `CLAUDE_CODE_HOST_SCHEDULED_RUN=1`.

**Optional, for bundled apps.** Version 0.3.282 offered a smaller entry point, `@anthropic-ai/claude-agent-sdk/core`. It includes query, MCP tool helpers, session mutations and `resolveSettings`, and it uses the zod and MCP SDK that the app has installed, so confirm that both are among the app's dependencies before switching imports.

**Optional, for hosts that supply policy.** Also in 0.3.282, host-supplied `managedSettings` gained support for two marketplace lists. `strictKnownMarketplaces` is an allowlist that takes effect only where admin policy defines none. `blockedMarketplaces` is a blocklist that is added on top of the admin's. Test both on a machine with admin policy and on one without, because the allowlist behaves differently in the two cases.